Stream-before-list is the call order for reconnecting PHP code to a running Claude Managed Agents session with the Claude PHP SDK. `streamStream()` is called first, and the open stream buffers live events. `events->list()` comes second and reads the history while that buffering goes on. Some events turn up in both places, and those repeats are filtered out by event ID when the stream is consumed.

```php
$streamingClient = new GuzzleHttp\Client(['stream' => true]);
$stream = $client->beta->sessions->events->streamStream(
    $session->id,
    requestOptions: ['transporter' => $streamingClient],
);

// Stream is open and buffering. List history before tailing live.
$seenEventIds = [];
foreach ($client->beta->sessions->events->list($session->id)->pagingEachItem() as $event) {
    $seenEventIds[$event->id] = true;
}
```